The test user limit for a Sign in with Claude OAuth app (beta) is 10 people. A newly created app starts in testing, when only the people under **Test users** can sign in, and the person who created the app is already one of them. To add someone, open the app's **Settings** tab in the Claude Console, enter their Claude account email address, click **Add**, and then click **Save changes**.